Setting up Workload Identity Federation for the Claude API takes three resources, all configured in the Claude Console before any workload can federate:

- a service account (`svac_...`), the identity the workload acts as
- a federation issuer (`fdis_...`), the registered identity provider
- a federation rule (`fdrl_...`), the binding between the other two

Read together, they state a trust relationship: "tokens signed by issuer X, with claims that look like Y, may act as service account Z."